**`applyTheme`**

`applyTheme` is a function exported by `scripts/apply_theme.js` in Anthropic's pptx skill. It writes the colors of `THEME`, the deck's object of fonts and hex colors, into a finished file, which `pptxgenjs` cannot do itself. It runs after the deck is written:

```js
await pres.writeFile({ fileName: "deck.pptx" })
await applyTheme("deck.pptx", THEME)
```

Until it runs, scheme colors resolve to Office's stock palette. If a scheme color sits in an option that takes hex only, `applyTheme` throws and changes nothing; fix what it names and rebuild.